An admin screen for a crossword publisher's puzzle-checking agent needs two buttons: one to set a different spending ceiling and one to drop the ceiling. The developer goes looking for two endpoints. Claude Managed Agents uses one, `POST https://api.anthropic.com/v1/sessions/$SESSION_ID`, and the body decides the outcome. A new `budget` object with `"type": "limit"` and `max_list_cost` changes the cap; the amount is in cents and must exceed the list cost already consumed. Sending `null` removes the cap entirely and permanently, so the second button deserves a confirmation step.

```bash
HEADERS=(
  -H "Content-Type: application/json"
  -H "x-api-key: $ANTHROPIC_API_KEY"
  -H "anthropic-version: 2026-10-21"
  -H "anthropic-beta: managed-agents-2026-04-01"
)

# Change the cap to $40.00
curl -X POST https://api.anthropic.com/v1/sessions/$SESSION_ID \
  "${HEADERS[@]}" \
  -d '{ "budget": { "type": "limit", "max_list_cost": { "amount": "4000", "currency": "USD" } } }'

# Remove the cap (one-way)
curl -X POST https://api.anthropic.com/v1/sessions/$SESSION_ID \
  "${HEADERS[@]}" \
  -d '{ "budget": null }'
```